**Q: For archiving a pile of emails in the email-agent demo, I think the handler runs a Gmail-style search and archives the results one by one in a loop. Correct?**

Correct. The action-creator skill in Anthropic's claude-agent-sdk-demos repository calls this the bulk email operation pattern: search emails, filter, apply an operation to each, and return a count. In its example, the action's handler calls `context.emailAPI.searchWithGmailQuery(query)`, awaits `context.archiveEmail` on each result's `messageId`, and reports how many emails were archived in the result message.

```typescript
const emails = await context.emailAPI.searchWithGmailQuery(query);
for (const email of emails) {
  await context.archiveEmail(email.messageId);
}
return { success: true, message: `Archived ${emails.length} emails` };
```

The `context` object is the `ActionContext`, which gives handlers their email capabilities at runtime.